**`String(number)` in JS is a safe stand-in for Python's `str(float)`, right?**

No, they differ, and the run1-toml difference report in Anthropic's code-migration-kit-with-claude-code repository caught it in a TypeScript port of toml 0.10.2's encoder. The rulebook-driven port rendered infinity as `"Infinity"` where Python gives `inf`. Amendment 3 proposed a float-formatting row for rulebook section S2 that mandates `nan`, `inf` and `-inf` for non-finite values. The report described that mapping as closed-form and an exact match for both Python and TOML, so no TODO would be permitted for it. The remaining exponent-form divergences, such as `1e-05` versus `0.00001`, would be enumerated as accepted-with-marker: tolerated, but flagged.